Whether users can make designs and slide decks in Code sessions of Claude Desktop on third-party (3P) depends, from version 20.3155.0 on, on three keys: `artifactsDesignEnabled`, `artifactsSlidesEnabled` and `artifactsEnabled`. Live artifacts, which are interactive pages saved on the device, follow separate keys such as `liveArtifactsEnabled`, and those keys cover Code sessions as well. An administrator therefore can't switch live artifacts off through `artifactsEnabled`, because that key's scope is limited to Design and Slides artifacts.